The routing layer at an architecture firm sorts incoming security events into tables by class number. Records about someone vouching for a security control have no number yet, so they pile up in a table named "misc".

Those records are `org_security_control_attestation_updated` activities, part of Security posture in Anthropic's Compliance API. An attestation is a person's statement about a control. In the mapping to OCSF 1.6.0 (the Open Cybersecurity Schema Framework, an open schema for security events), they become Entity Management events. The class fits because it reports an operation on a managed entity, and the entity here is the organization's attestation for a security control.

Set two constants on each such event:

```json
{ "class_uid": 3004, "category_uid": 3 }
```

`3004` is Entity Management, and category `3` is Identity & Access Management.